**Starting a profile on claude.ai**

A Max or Ultra subscriber who wants a username and a page for sharing artifacts begins at the bottom left corner of claude.ai, where their name or initials appear. Selecting those comes first. The next selection is the item labeled Create Claude profile. Anthropic gave these steps on December 15, 2026, when Claude profiles and usernames were in beta on both plans.